# How to run Claude Code unattended for a plugin project on GitLab

These steps suit a team that develops a Claude Code plugin in a GitLab repository and runs headless sessions, meaning `-p` or Agent SDK sessions with no interactive terminal.

1. **Validate the plugin in a form that a script can read.** Claude Code 2.1.259 (September 2, 2026) added `--json` to the validator, which produces a machine-readable validation report.

   ```bash
   claude plugin validate --json
   ```

2. **Stop prompts from waiting on nobody.** The same release added `--permission-prompts none` for unattended headless hosts. It automatically denies anything that would prompt. The active permission mode, including auto mode, keeps deciding, so the flag does not replace the mode.

   ```bash
   claude -p --permission-prompts none "Summarize the failing tests"
   ```

3. **Skip the GitHub installer.** `/install-github-app` is GitHub-only. Version 2.1.259 made it say so when run inside a GitLab repository and point to the GitLab CI/CD docs. That release also taught Claude Code to recognize `glab mr create/merge/close/reopen/note/update`, so merge requests show as `MR !N` in the collapsed tool summary and refresh the footer MR badge.

4. **Use the commands that headless sessions gained.** Claude Code 2.1.260 (September 3, 2026) added `/reload-plugins` to headless sessions, so it appears in the Claude Code Desktop and SDK command lists. It also added a text form of `/advisor` for the desktop app, Remote Control and other headless sessions: `/advisor`, `/advisor <model>` and `/advisor off`.

5. **Adjust what you expect from a self-hosted runner.** With `--kill-session-after-min`, version 2.1.260 released a session that was only waiting on its user, leaving it paused and resumable on the next message. Earlier versions killed such a session and reported a failure.